`read:compliance_user_data`, held by a Compliance Access Key, covers sessions in Anthropic's Compliance API in addition to claude.ai chats, files, and projects. The key can list the sessions that an organization's users run in Claude apps and agents, for example Cowork and Claude Code, and it can retrieve their transcripts. For Claude Enterprise organizations, local session transcript content isn't captured while the Compliance API is off, so that content can't be retrieved later.